**Short version wanted:** Newest-first read of a huge local session died with `transcript_page_read_limit_exceeded`. Claude Compliance API. What does the recovery loop look like?

**Answer:** Begin a new walk (one pass through the session's pages) in oldest-first order. The first request carries no `page`, and `order` is either `asc` or absent:

```text
GET /v1/compliance/apps/sessions/local/{session_id}/messages?order=asc
GET /v1/compliance/apps/sessions/local/{session_id}/messages?order=asc&page={next_page}
```

Repeat the second form with each new `next_page` value until `next_page` is `null`. Set your client's request timeout to at least 5 minutes for this walk.

The walk will return messages that you saved during the newest-first attempt. Those keep the same `id`, so deduplicate on `id` as you write them. If this walk returns the same error, do not retry it.